A tool loop that ends on `max_tokens` or `end_turn` returns its last message with no tools executed, and the same goes for every stop reason outside a set of three. Those three keep the conversation going: `tool_use` triggers tool execution, while `pause_turn` and `compaction` cause the turn to be resent unchanged so that the server can resume it. In the Anthropic Go SDK, these values appear in a message's `StopReason` field, and `BetaToolRunner` is the component that applies the rules.